**Choosing a NightVision plugin skill for the task at hand**

The NightVision plugin, listed in the Claude plugin marketplace, brings NightVision's security scanning into a development workflow. It responds to natural language, and each of its four core skills also has a slash command for direct invocation. Whichever route you take, the setup is the same: install the NightVision CLI, then authenticate with your API token.

**If you need a new scan,** use Scan Configuration. Its command is `/scan-configuration`, and a matching prompt is "Set up a NightVision scan for my web app at https://myapp.com".

**If you have findings to work through,** Scan Triage is the skill to call. Type `/scan-triage`, or write "Triage the results from my latest NightVision scan".

**If you want a description of the API in your code,** choose API Discovery. Run `/api-discovery`, or ask it to "Extract an OpenAPI spec from this codebase".

**If scanning should be part of a pipeline,** turn to CI/CD Integration with `/ci-cd-integration`. A prompt such as "Add NightVision scanning to my GitHub Actions pipeline" asks for the same work. GitHub Actions is one of six systems for which this skill generates pipeline configurations. The other five are GitLab CI, Azure DevOps, Jenkins, BitBucket and JFrog.